More precise instructional content, aligned to academic standards, is the outcome that one K-12 plugin's Claude marketplace listing says users can generate. By the listing's account, such content supports coherent learning, and it reflects both educational best practices and learning science. The plugin described this way is Learning Commons, which users connect to Claude.